**Which message thread setups reject late async results specifically? I'd like a list for code review.**

Two setups in the Claude Messages API are expected to return the 404 `thread_not_found` error for a late result, which is output delivered afterward for an earlier async call:

- The thread starts at a `compaction` block.
- The thread's `tools` includes a server tool, and the late result follows a response that ended the turn.

Reviewers should also flag two broader cases that hit running results too: tools defined by a `tool_addition` block, and results sent after a response with an unfinished server tool call, MCP connector call, or run of Claude's code. The recovery for all of them is a new create request that replays the conversation and includes the result.